The `value` field of each `limits` item in a Claude API Set Workspace Rate Limits request (`POST /v1/organizations/workspaces/{workspace_id}/rate_limits/{rate_limit_id}`) takes either an integer or `null`. An integer, with a minimum of 0 and a maximum of 9007199254740991, sets the workspace override for the limiter type named in that item. Passing `null` clears the override, and the workspace falls back to the organization limit for that type.